A grant writer for a wildlife charity has a long funder brief and a folder of past reports. Single facts are not enough for her; she wants the full texts kept in the memory her team's AI tools use, and she wants to get passages back word for word later.

The handing-over-documents skill in the Dazzer plugin, listed in the Claude plugin marketplace, describes how a whole document reaches the Dazzer memory and is read back. It covers three things that match her needs. Writing that was read can be handed over together with its description. A file or a folder can be sent over the web, which fits her folder of reports. A document can then be read back quoted. The skill is one of seven that carry Dazzer's rules for using the memory.